`https://api.anthropic.com` is the audience to request for a JWT-SVID, the short-lived identity token from Idira Secure Workload Access (SWA), when it will be used with the Claude API through Workload Identity Federation. It should be the token's only audience. A JWT-SVID that also lists another service's audience could be presented to Anthropic by that other service. In spiffe-helper's `helper.conf`, the request looks like this:

```text
jwt_svids = [{
    jwt_audience       = "https://api.anthropic.com"
    jwt_svid_file_name = "token"
}]
```